`new AnthropicAws()` creates the TypeScript client for Claude Platform on AWS, the service where Anthropic operates the Claude Developer Platform through AWS infrastructure. The class is imported from the npm package `@anthropic-ai/aws-sdk`, with no braces around its name. An AWS region and a workspace ID are both required and have no default; the environment variables for them are `AWS_REGION` and `ANTHROPIC_AWS_WORKSPACE_ID`.

```bash
npm install @anthropic-ai/aws-sdk
```

```typescript
import AnthropicAws from "@anthropic-ai/aws-sdk";

const client = new AnthropicAws();
```